**How long does a cached schema stick around?**

*Reading up on structured outputs, I noticed that something gets cached. Is it the whole request, and does it expire?*

Only the JSON schema is cached, for up to 24 hours since its last use. Your prompts and Claude's outputs are not stored. The period is measured from the most recent use of the schema, not from the first.

For zero data retention (ZDR), the eligibility of Claude structured outputs is listed as qualified, and restrictions apply to Covered Models. Strict tool use, which you enable with `strict: true` on tools, is covered in the same way because it uses the same grammar pipeline as JSON outputs.